Secure storage in Claude Desktop on third-party (3P) means Keychain on macOS, DPAPI on Windows, and GNOME Keyring or KWallet on Linux. While it isn't available, Code sessions don't receive the environment variables that the user saved in the app's settings; the exception is `CLAUDE_CONFIG_DIR` in version 20.24353.0 or later. On a Mac or on Windows, the built-in browser also keeps cookies and other website data only in memory. Restarting the app can restore secure storage, so the user should try that first.